**Letting Sentry reach the autofix host without exposing everything else**

Sentry has to deliver webhooks to the host, but the host's other routes should stay private, since its fix list at `GET /` is unauthenticated. For the Sentry autofix quickstart in `anthropics/claude-quickstarts`, the README's pre-deployment advice handles this in two parts. A tunnel or proxy should forward a single path, `/webhooks/sentry`, and nothing more. Unless auth has been placed in front of the remaining routes, the `HOST` setting should stay at `127.0.0.1`.